**`claude_code_security_vulnerability_deleted`**

The `claude_code_security_vulnerability_deleted` activity in the Compliance API feed (`GET /v1/compliance/activities`) records that a Claude Code Security vulnerability finding was permanently deleted. Two fields identify what was removed. `scan_id` is a string holding the tagged ID of the scan the finding belonged to. `vulnerability_id` is a number, the finding's numeric ID as shown in the product.